A software architect sketching on a whiteboard needs many workers to accept incoming results without any of them having to remember what came before. Anthropic solved this for its test selection service, which picks the tests that run on each pull request. As Sachin Malhotra described in September 2026, the team took Claude's advice and gave the service an in-memory data store, offloading much of the in-memory processing that the old single process did. Any listener worker can now process any test result, append it to a journal in the store, and move on without holding anything in memory. Being stateless makes the workers horizontally scalable. A small separate consumer process rolls the journal up into per-test history every few seconds, and the selector, which chooses the tests, can look up relevant history quickly.